`ui_state_update` is a server-to-client WebSocket message defined in the UI State and Components Specification, a design spec for the email agent demo in anthropics/claude-agent-sdk-demos. The server broadcasts it to all clients when a UI state instance, a piece of persistent structured data, is created or updated. The `stateId` field identifies the state, and `data` holds the full state object. Its TypeScript shape is:

```typescript
{
  type: 'ui_state_update',
  stateId: string,
  data: unknown // The full state object
}
```